# Code review: a shell script that exports chat project activity

A teammate at a Claude Enterprise organization submitted this Bash script, which calls Get Chat Project Usage, a beta analytics endpoint of the Claude API:

```bash
curl https://api.anthropic.com/v1/organizations/analytics/apps/chat/projects \
    -H 'Authorization: Bearer $ANTHROPIC_API_KEY' > projects.json
```

**Comment 1: quoting breaks authentication.** Sending the key as a bearer token in the `Authorization` header is the right approach. Single quotes stop the shell from expanding the variable, though, so the literal text `$ANTHROPIC_API_KEY` is sent. Switch to double quotes, and confirm that the key has the `read:analytics` scope, which this endpoint requires.

**Comment 2: the version header.** `anthropic-version` is optional here, so its absence is not a defect. Anthropic's reference request does include it, with the value `2026-10-21`. Applying both comments gives the minimal call:

```bash
curl https://api.anthropic.com/v1/organizations/analytics/apps/chat/projects \
    -H 'anthropic-version: 2026-10-21' \
    -H "Authorization: Bearer $ANTHROPIC_API_KEY"
```

**Comment 3: the file will not be a bare array.** On success (status 200) the body is an object. The project activity rows sit under `data`, so whatever consumes `projects.json` has to read that field.

**Comment 4: one request may not be the whole export.** The second top-level field, `next_page`, is an opaque cursor for the following page. The script ignores it and would drop everything beyond the first page, which holds 100 results by default. Repeat the call with the cursor in the `page` query parameter, and stop once `next_page` comes back null, the signal that no more results remain.